**Q: Which block types does my code need to handle in `content` when reading remote session messages from the Claude Compliance API?**

A: There are four: `text`, `tool_use`, `tool_result` and `control`. On the endpoint `GET /v1/compliance/apps/sessions/remote/{claude_remote_session_id}/messages`, the `MessageListResponse` object represents a single entry in a remote session transcript, not the whole transcript. Its `content` is a discriminated union of those four block types, which means that each block is exactly one of the kinds and can be told apart from the others. A parser should therefore have a branch for each of the four, `control` included. Thinking blocks and images are not included in these transcripts.